Hannah leads a small tooling group and has to decide where a new Claude Code plugin should keep each project's options and remember things between runs. The plugin-settings reference in the plugin-dev toolkit points to the `.claude/plugin-name.local.md` pattern, a markdown file named after the plugin inside the project's `.claude` folder.

According to the reference, the pattern offers simple configuration that people can read, and settings that apply per project. The file is gitignored, which the reference calls version-control friendly. Standard bash tools can parse it easily. One file holds both structured config, in YAML frontmatter, and freeform content, in the markdown body.

The reference recommends the pattern for any plugin that needs user-configurable behavior or state persistence. Its two worked examples are multi-agent-swarm, with `.claude/multi-agent-swarm.local.md`, and ralph-loop, with `.claude/ralph-loop.local.md`.